Two MCP servers for Anthropic's bio-research plugin need a separate installation, because using them means downloading binary files. One is a genomics platform and the other is a tool database, and neither is required. So that researchers learn these extras exist, the plugin's `start` skill directs Claude to bring them up in the fourth step of its orientation.